Neither benefit of an approval through a vendor's link starts on the company's action alone. After telling the vendor that Anthropic approved it, the company asks when its Claude requests have been moved, because the data retention exemption takes effect at that point. After accepting the terms for the beta Enterprise Frontier Safeguards (EFS) program, the company still needs its bucket and key connected and EFS switched on inside the product it uses. In both cases the party that makes the last move is the vendor.